**Worked Example: Shorthand in the Productivity Plugin**

The Claude marketplace listing for the Productivity plugin illustrates its memory feature with a single request. A user says:

"ask todd to do the PSR for oracle"

Three parts of that sentence depend on context that the words do not supply. "todd" is a first name with nothing else to identify the person. "PSR" is an abbreviation that goes unexplained. "oracle" points to a deal without spelling out which one. The listing claims that with the plugin, Claude knows exactly who, what, and which deal the user means.

The feature credited with this result is a two-tier memory system, which teaches Claude the user's shorthand. The example also matches the three things that the listing says Claude learns about a user: people, projects, and terminology. The listing's stated purpose for this learning is that Claude behaves like a colleague and not like a chatbot.

One command in the plugin proposes additions to that memory:

```
/update --comprehensive
```

It runs a deep scan of the user's email, calendar, and chat. Two results come out of the scan. It surfaces todos that the user missed, and it suggests new memories.